**Total beginner here. I want to write a round-trip check: send a file to Claude's file storage, fetch it again, and compare. Which two calls is that?**

In the Claude Files API the pair is UploadFile and DownloadFile:

```
POST /v1/files
GET  /v1/files/{file_id}/content
```

The `POST` sends the file up. The `GET` brings its content back down, with `{file_id}` replaced by the ID of the file you want. Keep the `/content` suffix on the second call: without it, `GET /v1/files/{file_id}` is a different operation, GetFile, which returns the file's metadata and gives you nothing to compare against the original. Both requests carry your API key and an `anthropic-version` header. The Files API is out of beta, so you can leave `anthropic-beta` off.